**`sign_convention` and `mixed_sign`**

`sign_convention` is an integrity flag in the data-consolidate skill of Claude for Manufacturing. It fires on `sales_orders` and fulfilment rows when every line of that record type from a given source system is negative. The `qty` field then holds the absolute value, the signed value remains in `qty_verbatim`, the rule is stated once per source system in the figures block, and a demand total is never negative. `mixed_sign` fires instead when some lines are negative and some positive. In that case no sign is changed and no total is computed for that record type until the plant says what the signs mean.